**Q: I reused a working agent config in a tighter environment, and now no session will even start. It's a 400 before anything runs. The agent has web search limited to a few domains.**

Compare two lists: the web tool's `allowed_domains` and the environment's `allowed_hosts`. Under a Claude Managed Agents rule from October 7, 2026, with `limited` networking, creating a session fails with a 400 error when an enabled web tool's `allowed_domains` has an entry that isn't within `allowed_hosts`. A session update that adds such an entry fails the same way.

Either remove the entry from `allowed_domains` or add the host to `allowed_hosts`. The second option also opens that host to the sandbox.